A wedding planner on a Claude Max plan has used most of her Fable allowance and has an evening of vendor schedules ahead. She thinks she must keep going until Claude stops her before she can claim the free top-up from the Fable 5.2 launch.

She doesn't have to wait. A Fable limit reset, given to eligible accounts for the Claude Fable 5.2 launch on November 9, 2026, can be used at any time before it expires, whether or not a limit has been reached. Under Limit resets, she selects "Reset for free," and her Fable usage is restored right away. If her account has a five-hour limit, that window is refilled too.

The timing is still worth a thought, because a reset can't be undone after it's used. On Max plans, these resets expire on March 8, 2027 at 11:59 pm PT.